Setting a token budget for thinking is no longer how depth of reasoning is controlled once code leaves Claude Opus 4.6 or earlier for Claude Fable 5.2. Requests that send `thinking: {type: "enabled", budget_tokens: N}` should drop it and pick one of five levels instead, through the `effort` parameter, whose default on Claude Fable 5.2 is `high`. The same cleanup of Messages API requests strips three more parameters: `temperature`, `top_p`, and `top_k`.